**Changing `inferenceBedrockSsoStartUrl` across the fleet next week. Do users stay signed in?**

No, plan for everyone to sign in again. In Claude Desktop on 3P with Amazon Bedrock, `inferenceBedrockSsoStartUrl` is one of the four `inferenceBedrockSso*` keys behind in-app AWS sign-in, the mode where users authenticate through IAM Identity Center from the app. When you deploy a different value for that key, the app finds no stored token for the new URL. On the next launch it shows the **Sign in with AWS** page, and each user goes through the browser approval in the AWS access portal as they did on first launch.